Tool arguments do not arrive decoded in the Claude Go SDK. A developer who reads `block.Input` on a tool call gets a `json.RawMessage`, unparsed JSON with no Go fields to read. To obtain usable values in a manual loop, switch on the block's type to get the `anthropic.ToolUseBlock` variant, take its raw JSON, and unmarshal that into a struct.

```go
switch variant := block.AsAny().(type) {
case anthropic.ToolUseBlock:
    if err := json.Unmarshal([]byte(variant.JSON.Input.Raw()), &in); err != nil {
        log.Fatal(err)
    }
}
```

The accessor that supplies the JSON is `variant.JSON.Input.Raw()`.